**I'd like Claude to run the analysis scripts it writes. I was about to build a sandbox on my own servers, but is there something simpler?**

Yes, the Claude API offers a code execution tool that lets Claude run code in a secure, sandboxed container. It is a server-side tool, which means it runs on Anthropic's infrastructure and you execute nothing client-side.

Compare that with a user-defined tool, where the response contains a `tool_use` block and your code must run the tool and send back a `tool_result`. With code execution, you include the tool definition in the `tools` array and Claude handles the rest:

```json
{
  "type": "code_execution_20260120",
  "name": "code_execution"
}
```